**What to add to an offboarding checklist for Claude agents on Google Cloud**

An offboarding checklist that ends at revoking Google Cloud access misses agent work already in motion. Add an item: look through the sessions and deployments that the departing user created. The same item belongs in the routine for rotating a service account. It's needed because Claude Managed Agents on Claude Models on Google Cloud (Anthropic managed), the Claude API operated by Anthropic with access handled by Google Cloud, doesn't verify access again while sessions run or when scheduled deployments (a beta feature) start their scheduled runs.